Context editing and the memory tool were tested by Anthropic on an internal evaluation set for agentic search, made up of complex, multi-step tasks. In results reported on September 29, 2025, combining the two improved performance by 39% over baseline, and context editing alone delivered a 29% improvement. Both are Claude Developer Platform features: context editing clears stale tool calls and results, and the memory tool stores information in files outside the context window.